**Which redirect URI and state do I use when I report an error back to Claude?**

*I'm building sign-up with Claude for my connector. There are two requests in flight and two `state` values. Which one goes on an error redirect?*

Use Claude's. In connector sign-up with Claude (a beta), Claude's request asks your authorization server for access to the person's account, and your own sign-in request asks `auth.claude.com` who the person is. A redirect that reports an outcome to Claude, such as `error=access_denied` or `error=server_error`, goes to the `redirect_uri` from Claude's saved request and carries that request's `state`, not the random `state` you generated. Two cases don't redirect to Claude at all: a callback with an unrecognized `state` or a missing or wrong `iss`, and a saved request older than 30 minutes.